**The pod restart that closes the Helm steps of an MCP tunnel correction**

The pod restart is the final Helm step when you correct the domain or ID of a Claude Enterprise MCP tunnel with a setup-issued server certificate. It exists because the upgrade that reruns setup doesn't always replace the pods. Wait until setup has passed, any rollout has ended, and the first command lists no `Terminating` pod, and only then run the second:

```bash
kubectl -n mcp-tunnel get pods -l app.kubernetes.io/component=gateway
kubectl -n mcp-tunnel rollout restart deployment/mcp-tunnel
```

Replace `mcp-tunnel` if your install has another name. Research preview tunnels must run release 3.0.0 or later.